**Q: I'm pretty new to all this and a little nervous about signing up. Does the Claude Academy course "AI Capabilities and Limitations" throw you straight into next token prediction, or is there some kind of warm-up first?**

There are introductory lessons first. The course opens with a section called "Getting started", which has three lessons:

1. "Intro to AI Capabilities and Limitations"
2. "What We Mean by AI"
3. "How AI Gets Its Character"

Next Token Prediction, the first of the four core topic sections in "AI Capabilities and Limitations", begins only after those three. If you follow the 13 lessons in their listed order, "How AI Gets Its Character" is the last one you take before reaching the lesson "Next Token Prediction".